**A `size` field that may only be small, medium, or large**

An order parser needs JSON from Claude in a set shape, with `size` drawn from three allowed values. Older code might have coaxed this out with a prefill, text written as the final `assistant` message. The Claude API's replacement is a schema that the response must follow, with the three values listed in an `enum`. On Claude 5.5 and earlier models, capitalization is exempt from that restriction. The feature is structured outputs, set through `output_config.format`.